While debugging a ticketing site, Tomás finds a request whose User-Agent looks like ordinary Chrome on Linux, except for one unfamiliar piece in the middle: `Claude-Agent/1.0`. He wonders whether a script is pretending to be Chrome.

A genuine request of this kind does come from a real browser. Some Claude products, including Claude Duet, use a browser running on Anthropic's infrastructure to complete tasks at a user's direction, which is called agentic browser use. The request carries that browser's own User-Agent header, and the token `Claude-Agent` is added to it to indicate that a hosted Claude agent is driving the browser. That explains why the string reads as a normal browser with one addition.

The header alone doesn't settle whether Tomás's request is authentic, since anyone can send it. He should compare the source IP with the addresses listed under Claude-Agent at https://claude.com/.well-known/sail.